Stopping rules in the Section 10.6 guidance of Anthropic's clinical-trial-protocol skill come in three kinds. Safety rules concern excess serious adverse events (SAEs), specific Grade 4 toxicities, or deaths exceeding a threshold; the SAE and toxicity thresholds are left as template placeholders, written `[threshold-fold increase]` and `>[X]%`. The futility rule is conditional power below 20%. The efficacy rule is met when the result crosses a pre-specified boundary.